**View, create, string-replace and error results**

Results of the `text_editor_code_execution` server tool come in four shapes in requests to Claude's beta Messages API. A view result follows `BetaTextEditorCodeExecutionViewResultBlockParam`, and a string-replace result follows `BetaTextEditorCodeExecutionStrReplaceResultBlockParam`. A create result is typed `text_editor_code_execution_create_result` and includes the boolean `is_file_update`. The fourth shape is an error. Each one is passed as required `content`, with a required `tool_use_id` and optional `cache_control`, in a block of type `text_editor_code_execution_tool_result`.